**Does the `claude-code-fixed` copy of Claude Desktop's helper on macOS need its own allow rule?**

It depends on how you allow the helper. The agent helper is the signed binary that runs Claude Desktop's chats, tasks, and Code sessions, and a Code session on a Mac can start it from a copy in the `claude-code-fixed` folder. That copy carries the same Team ID (`Q6L2SF6YDW`) and Signing ID (`com.anthropic.claude-code`) as the helper, so a rule based on signing identity already covers it. With path-based rules, you do need to act: allow the entire `claude-code-fixed` folder, which for Claude Desktop on third-party (3P) is `~/Library/Application Support/Claude-3p/claude-code-fixed`.